**Do I have to start a Security posture scan first?**

*I expected to POST something to Anthropic's Compliance API, get a job back, and poll it for our Security posture results. Which call kicks that off?*

A single `GET` does the whole job. Request `/v1/compliance/organizations/{organization_id}/security_posture`, and the response body holds that organization's current results:

```bash
curl --fail-with-body -sS \
  "https://api.anthropic.com/v1/compliance/organizations/91012d09-e48b-438e-a489-1bebfd8fa6f9/security_posture" \
  -H "x-api-key: $ANTHROPIC_COMPLIANCE_ACCESS_KEY" \
  -H "anthropic-version: 2026-10-21"
```

The scope of each call is exactly one organization, the one whose UUID is in the path. Reading three organizations therefore takes three requests. The response is not paginated, so everything the endpoint returns for that organization arrives in that one body.